KoalaFix runs as a hosted server that a team's AI assistants connect to over MCP. Claude, Claude Code and whatever other AI assistants the team uses all reach the same server. Because the memory lives in that one place, a note saved from one assistant can be recalled from another. KoalaFix is listed as a connector in the Claude marketplace and serves software teams that use more than one AI tool.